An oncology researcher has just signed up for Owkin's platform and opens Claude expecting to ask about eosinophils in breast cancer slides, but the two are not yet linked. She has to connect the Owkin connector, which is what gives Claude access to Pathology Explorer, Owkin's AI agent for H&E slides from TCGA. For an individual Claude user the steps are short. She opens Settings > Connectors, finds "Owkin" in the list, and clicks "Connect". Claude then shows instructions for entering her Owkin credentials, and following them authenticates the connection. Those credentials come from a user account for Owkin's platform, which is the prerequisite for access and which she already has. The integration is intended for pharma researchers and healthcare providers, for Research Use Only.